Suppose a language school's assistant only needs to open course calendars and read them. Its developer wonders whether removing abilities she never uses will make requests smaller, and how she would know before paying for a run.

The browser use tool on Claude Platform is a set of member tools, and its token overhead depends on which members are on. The defaults cost about 6,600 input tokens. Disabling a member through `configs` reduces that number, although at least one member must stay enabled:

```json
{
  "type": "browser_toolset_20260801",
  "configs": {"left_click": {"enabled": false}}
}
```

Going the other way, enabling all four optional members adds about 880 tokens. To see the effect of a configuration ahead of time, she can use the token counting endpoint, which returns an estimate. After a real request, the `usage` field of the response holds the exact count.